A news-archive tagging service assumes that shutting down a departed publisher's workspace wipes everything in it, so its teardown script has no cleanup stage.

Archiving doesn't work that way on Claude Platform. For a workspace linked to the user profile of an Enterprise Frontier Safeguards (EFS) customer, archiving leaves the files and message batch results in place, and afterward they can be neither downloaded nor deleted. Anything still in the workspace stays there, out of reach.

The script needs a stage before archiving that downloads the files and results the service needs and deletes those it must erase. There is no second attempt, because archiving can't be undone. Archiving stops requests, though not always at once, and the deletion procedure has the service stop every request carrying the publisher's user profile ID as its first step.